**Which Claude Admin API routes add a WIF service account to a workspace or take it out again?**

Use the `workspaces` subresource of the service account. In Workload Identity Federation (WIF), a service account (ID prefix `svac_`) needs membership in a workspace before federated tokens can act in it. Membership in the organization's default workspace is implicit, and explicit memberships in other workspaces are handled with `GET`, `POST` and `DELETE`.

`GET` and `POST` go to `/v1/organizations/service_accounts/{service_account_id}/workspaces`. `DELETE` names the workspace in the path, so it targets `/v1/organizations/service_accounts/{service_account_id}/workspaces/{workspace_id}`. Send the API version header and an OAuth bearer token with the `org:admin` scope on each request. Admin API keys are not accepted on these routes.